A developer who wants Claude to operate a desktop through screenshots, clicks, and typing has to build on the Messages API, because Claude Managed Agents lacks this capability. The request goes to `/v1/messages` and carries the `computer` toolset or tool. Whether support counts as available or beta is decided model by model; on the Claude API, Claude Sonnet 5 falls in the first group and Claude Haiku 4.5 in the second. Anthropic calls this feature the computer use tool.